Priya maintains about thirty instruction folders for her team's repository and suspects that a few have broken headers. She has been opening each file by hand and squinting at colons and indentation.

Those folders are Claude Code skills, each defined by a `SKILL.md` file with YAML frontmatter, and Claude Code can find the broken ones for her. Running `claude plugin validate` on a skills directory identifies `SKILL.md` files whose frontmatter doesn't parse:

```bash
# project skills
claude plugin validate .claude/skills

# personal skills
claude plugin validate ~/.claude/skills
```

This use of the command requires Claude Code v2.1.233 or later. The check matters because a skill with malformed frontmatter loads with empty metadata: `/skill-name` still works, but Claude can't match requests against its `description`, so the fault is easy to miss.